**Annotated request: reading a computer use `tools` entry line by line**

Computer use lets Claude operate a desktop through screenshots, mouse and keyboard. A Claude API request switches it on with one entry in `tools`. This one uses the current form, the computer toolset:

```json
{
  "type": "computer_toolset_20260801",
  "configs": {"zoom": {"enabled": false}}
}
```

*The `type` line.* This is all the entry needs. The toolset is generally available, so the request carries no beta header.

*The `configs` line.* A toolset bundles individual actions called member tools. The computer toolset has 17 of them, and every one starts enabled, `zoom` included. The optional `configs` map turns members off, and here it removes `zoom`. Without the map, all 17 are active.

*What is absent.* The entry has no `name`, no `display_width_px` and no `display_height_px`. Those fields belong to the earlier `computer_20251124` tool, which is declared with `name: "computer"` plus display dimensions and needs beta `computer-use-2025-11-24`. That tool still works on the models and platforms that offer it. A request has to pick one form, however, because `computer_20251124` and `computer_toolset_20260801` cannot appear together.

*What comes back.* The declaration decides where the application finds the requested action:

| Declared form | Where the action appears |
|---|---|
| `computer_toolset_20260801` | The `tool_use` block's `name`, such as `left_click` or `type`, with `"toolset_name": "computer"` on the block |
| `computer_20251124` | `input.action` |

An application that swaps the `tools` entry therefore has to change its dispatch code in the same edit, reading the member from `name` instead of `input.action`.